Ravi has already connected his laptop's folder so Claude can reach it. Now he wants a regression check done against an API that only answers behind his VPN, and he needs to tell Claude that this job belongs on the laptop.

In Projects in Claude Code, a public beta on Pro, Max, Ultra, Team, and Enterprise plans, each task becomes a thread that runs in the cloud unless you let Claude run it on your computer. Once a folder is connected through Remote Control, the request goes in the project conversation. Ravi opens the **+** menu, chooses **Work locally**, and writes what he wants done. In the Claude desktop app, the choice is named **Work in a local folder**.

Plain words work too. A message such as "Run the regression check on my computer" is enough, because it says where the task should run.